Jonas assumed that a spend report would come back as a plain list, so his import script loops directly over the response body. It fails immediately, because the body is an object.

His script calls Get Cost By Dimension (`GET /v1/organizations/analytics/cost`), a beta Claude API endpoint that needs an API key with the `read:analytics` scope or an Admin API key. A 200 response has four top-level fields:

- `data` is the array of cost rows.
- `data_refreshed_at` is the RFC 3339 timestamp of the export that served the response. It is null when no export yet covers any part of the range, and `data` is then empty.
- `has_more` says whether another page is available.
- `next_page` is the cursor to pass as `page`, or null when `has_more` is false.

Jonas loops over `data`, stores `data_refreshed_at` with the import, and uses the last two fields to page.